Each month a choir secretary updates last month's rehearsal notice on her Mac: she opens the file, swaps the dates, adds a paragraph, tidies the heading and sends members a PDF. She asks which of those steps Claude could carry out for her.

Word (By Anthropic), an extension that lets Claude work with Microsoft Word on macOS, provides nine tools, meaning named actions available to Claude:

- `create_document`
- `open_document`
- `get_document_text`
- `insert_text`
- `replace_text`
- `format_text`
- `save_document`
- `close_document`
- `export_pdf`

Going by the names, her routine lines up with `open_document` for the old notice, `replace_text` for the dates, `insert_text` for the new paragraph, `format_text` for the heading, then `save_document` and `export_pdf`. The extension needs her explicit permission through macOS security prompts before it accesses Word.